The output rules of design-space-explore, a skill in Anthropic's Claude for Manufacturing plugin, tell Claude to print every document it produces in full in the reply. Saving an additional copy as Word or Excel is fine, though never as `.txt`, while a file in place of the reply is not acceptable, since a document only on disk has been neither seen nor checked. Records handed to another skill are saved and summarised rather than pasted as raw YAML. The name on an approval is asked for, never taken from the account.